# Design note: `disableSideloadFlags` in Claude Code cloud sessions

`disableSideloadFlags` is a managed setting, available from Claude Code v2.1.193 and `false` by default. Its purpose is to stop users from getting around the plugin marketplace allowlist for a single run with `--plugin-dir`, `--plugin-url`, `--agents` or `--mcp-config`. Outside cloud sessions, a value of `true` makes Claude Code refuse those flags and exit at startup with an error naming them, except as the `allowedMcpConfigFlagServers` setting allows.

Cloud sessions enforce the setting by dropping configuration, and the session itself starts. There are two drops:

- **At startup**, Claude Code ignores server-delivered `--mcp-config` entries.
- **During the session**, it ignores server-delivered MCP updates. This is the path used by cloud session configuration and by SDK `setMcpServers()` calls that reach those sessions.

Some entries are exempt, and an entry that stays at startup is exempt mid-session as well. The exemptions include in-process `type: "sdk"` entries and a Claude Tag session's Slack tools. From v2.1.301, a self-hosted runner's repository tools stay too.

Earlier versions were stricter in two ways. Before v2.1.239, a server-delivered `--mcp-config` kept a cloud session from starting at all. Before v2.1.268, the startup drop and the mid-session drop both removed a Claude Tag session's Slack tools along with the other entries.